The payroll-prep skill in Anthropic's Small Business plugin tells Claude to ask which convention an uploaded timesheet uses for breaks. A sheet that already nets out lunch, if processed as though it does not, shortchanges everyone by half an hour a day. According to the skill, this one question prevents the most common upload error there is.